A warehouse inventory agent has a tool called `lookup_item`, a name that says nothing about barcodes. The developer worries that Claude will never find it in a big catalog when a worker asks about a barcode, and considers renaming dozens of tools.

With the Claude API's tool search tool, which finds and loads tools on demand on Claude 4.5 and later models, the name is only one of four searchable fields. Both variants, regex (`tool_search_tool_regex_20251119`) and BM25 (`tool_search_tool_bm25_20251119`), cover tool names, tool descriptions, argument names and argument descriptions.

```json
{
  "name": "lookup_item",
  "description": "Find a stocked product",
  "input_schema": {
    "type": "object",
    "properties": {
      "barcode": { "type": "string" }
    },
    "required": ["barcode"]
  },
  "defer_loading": true
}
```

Here the argument name `barcode` is among the searched text, even though the tool's name and description lack the word. Switching variants changes the query format and leaves the searched fields the same.